An invalid key, a bad request and a rate limit call for different reactions, so the Claude TypeScript SDK gives each one a class of its own. The invalid API key surfaces as `Anthropic.AuthenticationError`. The bad request arrives as `Anthropic.BadRequestError`. Being rate limited, where the right move is to retry later, produces `Anthropic.RateLimitError`. A handler that only needs the status can read the typed `status` field on the class that all of them extend, `Anthropic.APIError`.

```typescript
function logStatus(error: unknown) {
  if (error instanceof Anthropic.APIError) {
    console.error(`API error ${error.status}:`, error.message);
  }
}
```